After an upgrade of the Anthropic SDK or CLI, code that manages Claude API telemetry destinations (endpoints for OpenTelemetry spans) sees only the new response fields, even where a call was left in its old place. A delete response, for example, contains `telemetry_destination_id` instead of `id`. The reason is that the upgraded methods under `beta` omit the `anthropic-beta: telemetry-destinations-2026-08-11` header. The intended migration is to upgrade and then take the calls out of `beta`; in the Python SDK, the non-beta methods are on `client.organization.telemetry_destinations`.